Three kinds of input can leave a Claude Managed Agents agent waiting: approval of a tool call, the result of a custom tool, and the next message in the conversation. A backend that holds no SSE stream and does no polling can learn of these waits through a single webhook type, `session.status_idled`, which also covers a pause at the session budget. Applications that use async tools have a gap to allow for, since the webhook might not be sent for a call that is waiting on them.